**Which tag report fits: project tags only, or chat and session tags too?**

The Usage and Cost Analytics API offers Claude Enterprise organizations two ways to report by tag, where a tag is a key such as `cost_code` with a value such as `CC-4410`. A report by project tag counts the tags on claude.ai projects. A report with chat and session tags, in beta for eligible Claude Enterprise organizations, also counts tags that members put on work outside projects: chats, Claude Code sessions and Cowork sessions.

**Choose chat and session tags when:**

- You bill costs back to departments or clients, and part of their work happens outside any project.
- You need to identify the people whose usage hasn't been assigned to a department.

**Choose a report by project tag when** project tags are the only ones you want counted.

**Compare the setup before deciding.** Both reports start from the same prerequisites: access, a tag key and an Analytics API key. For the report with chat and session tags, having tagged projects is optional, so an organization that hasn't tagged a project can still use it.

The broader report has one more requirement. Members need a tag that they can attach to chats and sessions, and an owner grants that on the tags page at claude.ai/admin-settings/tags by switching the tag's **Chats and sessions** setting to **Optional** or **Required**. Once either is selected, members can tag a chat or session that isn't part of a project.

For example, an agency whose staff do client work partly in projects and partly in Claude Code sessions outside them needs chat and session tags to charge each client for both.